Twice a year, Elena needs a small edit in another team's billing service. She is a data engineer, and last time she spent longer cloning the project and installing its dependencies than making the change. She would rather not put that project on her laptop again.

For a repository that she hasn't cloned or doesn't want to set up on her machine, Elena can use a Claude Code cloud session, which runs Claude Code on cloud infrastructure and handles the environment setup for her. It works with any GitHub repository she has access to. She selects the repository at claude.ai/code and describes the change. Claude Code creates an isolated virtual machine, clones the repository into it, and runs any setup commands defined in the repository's configuration, such as installing dependencies. Claude then pushes its changes to a new branch for her review.